**No side door around an unparseable policy**

Claude Code exits on Ibrahim's build machine with `Managed settings document could not be parsed as a JSON object`. The release engineer tries his scripted `claude -p` run, then `claude doctor` for a diagnosis, and gets the same line both times.

That is expected. When a managed settings document, a policy the organization deploys, can't be parsed as a JSON object, the error appears in interactive sessions, `claude -p`, Agent SDK sessions, background sessions, and most subcommands, `claude doctor` included.

The message also narrows the search. A schema problem in a document that does parse doesn't produce this error, so the named document is failing to parse as a JSON object at all. Ibrahim reads the source named at the start of the line and asks the machine's administrator to fix or remove that document.